**`MAX_MCP_OUTPUT_TOKENS` in Claude Code**

`MAX_MCP_OUTPUT_TOKENS` configures Claude Code's limit for large Model Context Protocol (MCP) tool results. The default is 25,000 tokens. This limit is separate from the threshold of approximately 150,000 characters, which is specific to claude.ai and Claude Desktop and marks where a result is written to the filesystem of an active code execution sandbox. The two also differ in unit: Claude Code counts tokens, while the other threshold counts characters.